**From spreadsheet analysis to slides in one assignment**

Larger projects, such as an Excel analysis that ends as a PowerPoint presentation, became assignable to Claude once context could travel between the two Office add-ins. Users on any paid plan, on Mac or Windows, could start by downloading the Claude in Excel and Claude in PowerPoint add-ins. Anthropic launched this end-to-end, multi-step work across Excel and PowerPoint on February 24, 2026, labeling it an early research preview.